# Four mistaken beliefs about Claude's reporting APIs

Anthropic has two organization types: the Claude Console organization, for building with the Claude API, and the Claude Enterprise organization, for using Claude apps such as claude.ai. Several APIs report on them, and their coverage is easy to misremember.

**"Cost reporting is only for Claude Console organizations."**
The Usage and Cost Analytics API reports token usage and cost for either kind. A program that tracks spend calls it for a Claude Enterprise organization just as it does for a Claude Console organization.

**"The claude.ai dashboard is the only way to see how staff use Claude."**
The Analytics dashboard in claude.ai does show how people use Claude in a Claude Enterprise organization. A program that needs to report on that subject uses the Analytics APIs.

**"The Analytics APIs exist only for Claude Enterprise reports."**
They have two subjects. How people use Claude in Claude Enterprise is one, and Claude Code use is the other. Despite the similar name, they are separate from the Usage and Cost Analytics API, whose subject is tokens and cost.

**"The Compliance API returns the same material for every organization."**
Reading activity records is its basic job. The ability to read chats and files as well applies in Claude Enterprise. A Claude Console organization has a condition to watch: a Console Admin API key, the key that manages the whole organization, can read activity records through the Compliance API if the key was created after the Compliance API was turned on.